After a month of reports, a content editor at a travel booking site knows which destination pages need work. His problem is the next step: writing the improvements, getting them live, and not repeating the same chores by hand every week.

The Claude marketplace listing for Botify MCP, a plugin that brings Botify search data into Claude, describes three ways of acting on such findings. Page optimizations are drafted in Claude. They are then deployed from Botify. Recurring work is automated with AI workflows. The listing puts it this way: "Then act on it: draft page optimizations in Claude, deploy them from Botify, and automate recurring work with AI workflows."

For the editor, the division of places matters: the drafting happens in Claude, while deployment happens from Botify. This is the "action" half of the plugin's tagline, "AI search visibility, from insight to action".